November 2025 activity, or usage from the last half hour, stays out of reach for a Claude Enterprise organization even in its older analytics reports. The beta Usage and Cost Analytics endpoints start at 2026-01-01, look back 456 days and receive data 4 to 24 hours late. All three constraints also bind the legacy Enterprise reports under `/v1/organizations/analytics/`, which are `user_cost_report`, `user_usage_report`, `cost_report` and `usage_report`.